New Activity Feed activity and local session transcript content are the two kinds of data that an organization permanently loses while Anthropic's Compliance API is off. Neither one is captured during that time, so there is nothing to retrieve afterward. The transcript loss applies to Claude Enterprise organizations. Turning the API back on restarts both recording and capture, but only from that moment forward.